A travel agency runs an itinerary planner on Managed Agents. Its custom tool looks up destination guides and hands passages back to the agent. The developer reused a helper from an earlier Messages API project, which emits only a type, source, title and text for each passage, and she wants to know whether that is complete.

One field is missing. These passages are `search_result` blocks, Claude Platform's format for retrieved text with attribution. The general schema marks `citations` as optional and disabled by default, but Managed Agents requires it on each block, and `enabled` should be `true`:

```json
{
  "type": "search_result",
  "source": "https://example.com/guides/lisbon",
  "title": "Lisbon guide",
  "content": [{ "type": "text", "text": "Tram 28 is quieter early in the day." }],
  "citations": { "enabled": true }
}
```

She returns the blocks in a tool result, such as a `user.custom_tool_result` event. The resulting `agent.message` events still carry no citations.